**Several measured configurations, one production slot**

How should a team pick a winner once its eval has produced a pass rate and a cost figure for each Claude API setup? Sorting by price alone can reward a setup that gave back accuracy, and sorting by score alone ignores spend. Charting score against cost per task shows both at once. Any setup for which another one is cheaper and scores at least as well drops out of consideration. What remains is called the Pareto frontier, and it is the set that informs the cutover to production.